# Questions and answers: forking the Long-Horizon Coding Agent demo

These answers concern Anthropic's archived `riv2025-long-horizon-coding-agent-demo`, built for AWS re:Invent 2025 on Bedrock AgentCore and the Claude Agent SDK, and they reflect the deployment notes in its LEARNINGS.md.

**Can a fork run unchanged?**
No. Hardcoded values and structural issues have to be changed before anyone other than the original author can use it. LEARNINGS.md says that none of these require logic changes, as all are configuration-level fixes.

**How does the runtime get the right `AGENT_RUNTIME_ARN`?**
The ARN, the AWS identifier of the AgentCore runtime, should become a runtime environment variable built in the Makefile from the runtime ID and account ID:

```makefile
AGENT_RUNTIME_ARN = arn:aws:bedrock-agentcore:$(CF_REGION):$(AWS_ACCOUNT_ID):runtime/$(AGENT_RUNTIME_ID)
```

The `launch` and `update-runtime-env` targets both need it, and all hardcoded fallback strings should be removed.

**What do screenshots depend on?**
They are stored in S3 when the agent generates a frontend, and `SCREENSHOT_CDN_DOMAIN` must be set.

**Which SSM parameters show session activity?**
They are `/claude-code/session-id` and `/claude-code/current-issue`, and they work once `ssm:PutParameter` has been granted.

**What if a session finishes in under 30 seconds, labeled `agent-complete`, without commits?**
LEARNINGS.md sets an order. Begin with `AWS_REGION` in the runtime environment, using `make get-runtime`. Next confirm that Secrets Manager holds the GitHub token in the correct region, then that `PROJECT_ROOT=/app` is set so prompts are found. Fourth, look on EFS, the persistent file system, for a leftover `agent_state.json` and delete it by hand if needed. Last, open the CloudWatch log group `/aws/bedrock-agentcore/runtimes/<RUNTIME_ID>-DEFAULT`, substituting the AgentCore runtime ID.